**Decision guide: new message, new words or revised HTML?**

According to its Claude marketplace listing, the Email Design & Copy - Automations.app plugin is built for creators, agencies, nonprofits and teams in any industry, who use it to design newsletters, launches, promotions, welcome emails and more. The questions below help such users choose among three of its skills.

**Does the message depend on a lifecycle stage or a customer event?**
Choose `design-lifecycle-email`. It both designs and writes the email, producing finished responsive HTML. The types it covers are welcome, onboarding, trial activation, abandoned cart, post-purchase and win-back emails. A creator greeting new subscribers would be in this case.

**Is wording all that is needed?**
Pick `write-email-copy`, which is meant for cases such as copy-only work or editorial polish. It can write from scratch or rewrite, and it handles subject lines, preheaders (the preview text beside a subject line), headlines, body copy and calls to action. The language and tone follow a brand that the user supplies.

**Is there already an HTML email, a design, copy or a mockup?**
Use `edit-email-html`. It revises an existing HTML email, and it converts a design, copy or mockup that the user owns into inbox-safe HTML. Approved copy, brand elements and campaign requirements are preserved. An agency holding its own mockup with signed-off text would fit here.

The last two skills treat text in different ways: `write-email-copy` exists to produce or change wording, while `edit-email-html` keeps approved wording intact.